**Q: I heard OpenRouter controls its access to Claude with ordinary AWS credentials. Is that accurate?**

Yes, according to Tomas Oliva, AI Platform Engineer, quoted on Anthropic's "Claude on AWS" page. He said that using Claude Platform on AWS, the option that provides the full Claude Platform with AWS-native authentication and billing, gave OpenRouter and its users direct access to the latest features of the native Claude API. On credentials, he said "we control access through the same AWS IAM credentials we use for other AWS services." IAM is Identity and Access Management, AWS's access-control system. Oliva also said Claude Platform on AWS had delivered consistent performance on uptime, latency, and throughput.